**If a new kind of actor edits an attestation, does the allowlist rule miss it?**

*My worry is an `actor.type` that's neither of the two I know about.*

It fires. Anthropic's sample Security posture rule for unexpected editors is written as a list of exceptions:

```sql
type == "org_security_control_attestation_updated"
AND actor.type != "system_actor"
AND NOT (actor.type == "user_actor" AND actor.user_id IN allowed_user_ids)
```

Only two actors stay quiet: a `system_actor`, and a `user_actor` whose `user_id` is in `allowed_user_ids`, the list of attestation managers that you keep in your SIEM. Every other actor on these Compliance API Activity Feed activities triggers the alert. The rule covers an attestation being recorded, changed, saved again, or cleared.